A translation agency's owner pictures a client opening a late notice, searching their files for the reference quoted in it, and finding nothing. Each of his invoices has two numbers, and he needs to know which belongs in the email. The invoice-chase skill in Anthropic's small-business plugin is firm on this for invoices that come from Airwallex. It tells Claude never to put Airwallex's own number in a reminder as the invoice number.

The reason is that the customer's copy carries the ledger number, the one from the owner's books. Airwallex assigns separate numbers in the style `INV-XXXX-0002`, which do not match a ledger invoice. The ledger number is stored in the Airwallex invoice's `metadata`, when the invoice has that field.